**What a Sandbox Runtime decider learns about each request**

To rule on a request with `allow`, `deny` or `need_body`, the decider process behind Anthropic Sandbox Runtime's proxy receives a description of it. The destination comes as `host` and `port`, lower-cased and stripped of any trailing dot, taken from the CONNECT target or, for plain requests, the absolute URI. The client's `Host` header is kept out of the `headers` map and shows up as `hostHeader` if it was sent. Other headers are listed under lower-case names with values in their original order, as in:

```json
"headers": { "content-type": ["application/json"], "accept": ["*/*"] }
```

An `id` counting strictly upward from 1 identifies each such message, which `srt-proxy` calls a `req` frame.